**Organization settings > Tunnels** in claude.ai leads to the page where an Owner or Primary Owner archives a Claude Enterprise MCP tunnel. Archiving is permanent and disconnects the tunnel's clusters and hosts, yet it does not revoke tokens. For that reason the Owner first selects **Revoke** in the three-dot menu of each token under **Connect tokens** and **Setup tokens**, and afterward selects **Archive** in the three-dot menu at the top of the page.